Olu's research script asks Claude to gather figures with a tool and then write a long report. He set `max_tokens: 1024` when he created the loop, wants more room for later requests, and also wants to see which settings produced each reply while he debugs.

Both needs are met by `#params` on the Anthropic Ruby SDK's beta tool runner, the helper from `client.beta.messages.tool_runner` that executes tools and continues the conversation. The method returns the runner's current parameters. Inspecting them shows the request parameters that resulted in the current response, and modifying them customizes the next request:

```ruby
runner.each_message do |message|
  puts runner.params

  runner.params.update(max_tokens: 9999)
end
```

One limit applies: `system_` and `tools` cannot change during a run unless the runner was created with `thread: false`, since it uses a message thread by default.